A developer at a tutoring company wants to adapt an open lesson-building workflow and needs to know what happens once a teacher says to go ahead and build. In Anthropic's `k12-lesson-plan-creation` skill, from the `anthropics/k12-teacher-skills` repository, that stage is Step 5, Output, which is done in one turn. It runs immediately when the teacher chose the full packet, or in the turn a draft is approved.

Step 5 has four parts. In 5a, Claude reads reference files and writes the common JSON file, `lesson.json`. In 5b, it makes every document in that same turn. In 5c, it closes by asking whether the teacher is satisfied and by offering iteration options. Part 5d governs revisions, so that one change leaves every document in sync. The developer can read the skill's `SKILL.md` in that order to follow the output from first file to later edits.